A reporting developer finds the first column of an existing slide table too narrow for research-firm names and wants to know where widths are stored in the markup. The PowerPoint XML Reference in the pitch-deck skill of anthropics/financial-services shows the basic structure of a table in OOXML, PowerPoint's XML format:

```xml
<a:tbl>
  <a:tblPr firstRow="1" bandRow="1">
    <a:tableStyleId>{5C22544A-7EE6-4342-B048-85BDC9FD1C3A}</a:tableStyleId>
  </a:tblPr>
  <a:tblGrid>
    <a:gridCol w="2000000"/>
    <a:gridCol w="1200000"/>
    <a:gridCol w="1200000"/>
    <a:gridCol w="1200000"/>
  </a:tblGrid>
  <!-- Row definitions follow -->
</a:tbl>
```

The `<a:tbl>` element is the table. Inside it, `<a:tblPr firstRow="1" bandRow="1">` carries an `<a:tableStyleId>`. Next comes `<a:tblGrid>`, with one `<a:gridCol>` per column, and the `w` attribute sets that column's width in EMUs, the measurement unit used in this XML. The row definitions follow the grid.

The pattern is for reading and targeted modification only. The reference says never to create a table from scratch in XML, since that will likely corrupt the file.